An agency owner wants to know which of his contractors used Claude Code recently and roughly what each one cost. The agency is an API customer, and he has been asking people one by one.

The team insights table in the Claude Console's Claude Code dashboard (platform.claude.com/claude-code) answers this per user. It covers the date range selected at the top of the dashboard, which defaults to the last 30 days, and has three columns:

- **Members**: users and API keys with reported Claude Code usage in that range. API key users appear by key name, and OAuth users appear by email address.
- **Spend**: total API costs per user.
- **Lines accepted**: lines the Edit and Write tools added or removed in accepted edits.

Spend here is an estimate, and the Cost page has actual costs.